`anthropic-messages`, `bedrock-invoke`, and `vertex-raw-predict` are the three request formats that a self-hosted Claude Managed Agents server can use with a model gateway (`inference.provider: gateway`). They differ in their default for `inference.gateway.streaming` (`CMA_INFERENCE__GATEWAY__STREAMING`), which controls whether replies arrive as the model produces them:

| `inference.gateway.format` | Streaming default |
| --- | --- |
| `anthropic-messages` | `true` |
| `bedrock-invoke` | `false` |
| `vertex-raw-predict` | `false` |

Set the value to `true` yourself to stream with either of the last two formats.